**Q: After I register a customer's S3 bucket from Python, how do I read back its ID and state?**

In the Anthropic Python SDK, the create call for an Enterprise Frontier Safeguards (EFS) customer bucket returns an object with the ID at `storage.id` and the status at `storage.status.type`:

```python
client = anthropic.Anthropic()

storage = client.beta.organization.external_storage.create(
    display_name="Example Co retention",
    user_profile_id="uprof_011CZkZCu8hGbp5mYRQgUmz9",
    provider_config={
        "type": "aws",
        "account_id": "444455556666",
        "bucket_name": "exampleco-claude-retention",
        "region": "us-east-1",
    },
)

print(f"id: {storage.id}")
print(f"status: {storage.status.type}")
```

The method sits under `client.beta`. Replace the account ID, bucket name and region with your customer's Amazon S3 details. Always pass `user_profile_id`, because it can't be added later and, without it, other customers' data can end up in the bucket.